Refusal handling is a step in `/claude-api migrate`, the subcommand with which the `claude-api` Agent Skill upgrades code to a newer Claude model. It adds a check for this value, placed ahead of the code that reads response content:

```text
stop_reason: "refusal"
```

The same step updates fallback code that was written against earlier preview shapes.